`ANTHROPIC_BASE_URL` and `ANTHROPIC_API_KEY` tell the SDK and the `ant` CLI where a self-hosted Claude Managed Agents server is and which key to send. They are not the only programs that read those names: Claude Code and `docker compose` read them too. Set both variables in a terminal that you reserve for the server, and run neither Claude Code nor `docker compose` there.